**Which source decides how Claude Code treats messages from other sessions**

When managed settings, the `--settings` flag, and user settings disagree about inbound cross-session messages, Claude Code takes the earliest value in that sequence, so a managed value beats both of the others and `--settings` beats the user file. When all three are silent, a project that says `hold` or `refuse` gets its way in place of the per-message decision Claude Code would otherwise make. Project files can only make handling stricter. This ordering governs the `crossSessionInbound` key.